Smart reports are a Claude feature that shows the work getting done with Claude in an organization, what that work costs, and where sessions run into friction. Anthropic announced on September 10, 2026 that they were available in beta. The changelog entry listed the account type as Enterprise and the department as IT and admins, so the beta was aimed at the people who administer Claude on Enterprise plans.